Developers who want Zoom meetings inside a React Native mobile app have a dedicated guide in the Zoom plugin for Claude, a partner-built plugin for planning, building, and debugging Zoom integrations. That plugin is published in the anthropics/knowledge-work-plugins repository on GitHub, under `partner-built/zoom-plugin`. Among its general use cases, the one covering this mobile scenario is titled "React Native Meeting Embed".